**What does the Dropbox plugin for Claude actually do?**

The Dropbox plugin for Claude, listed in the Claude plugin marketplace, connects Claude to your Dropbox account so that you can work with your files from inside Claude. Its listing describes finding, inspecting, organizing, sharing, and cleaning up content without leaving Claude. You can also save content that Claude generates into Dropbox and create sharing links, all without switching tools. A typical request from the listing is "Find the Q4 planning deck in Dropbox," typed in plain language once the plugin is installed and your Dropbox account is connected.